**We have one Python service and one TypeScript service on the Claude Agent SDK. If the Claude Code process dies partway through a run, can I write one handler expecting the same error everywhere?**

Don't count on a single error. The Claude Agent SDK runs each session in a `claude` CLI subprocess, and when that process exits mid-run, the error your application receives depends on two things. One is the SDK language, so Python and TypeScript can differ. The other is whether the CLI reported an error result before it exited. When diagnosing such a failure in a deployed service, note both the language and whether an error result arrived first.